Should a client still answer a pending tool call when part of a Claude Managed Agents session has already hit the budget cap? Yes. Settling the ask causes no model request, so the usual response is appropriate. Picture one thread awaiting a custom tool result while a second thread is paused at the cap. The session does not report `budget_reached` in this mixed state, even though a thread is paused for budget. Its session-level `stop_reason` is `requires_action`.